**How to tell a plant about a data problem, the Claude for Manufacturing way**

These steps come from `absent-is-not-zero.md`, guidance shared across the skills of Anthropic's Claude for Manufacturing plugin.

1. **Start from what the reader needs.** The file's "Saying it well" guidance holds that a person at the plant has no need of the mechanism. Two things matter to them: which numbers can be trusted, and what has to be fixed.

2. **For a stale export, give the date, the age, the consequence and a check.** A stale export is a scheduled data file that has stopped getting newer. The file's invented example reads:

   > "The inspection export last refreshed on 14 August, nineteen days ago. Every quality figure below is as of that date. Worth checking whether that scheduled job is still running."

   After reading this, the person knows exactly how much to trust the numbers.

3. **For a time conflict, report it without choosing.** When the declared time configuration disagrees with the data actually observed, a skill states the disagreement and does not settle on either one. A real clock skew is a finding that deserves to reach the plant's IT.

4. **For a true unknown, name it and stop.** If something genuinely cannot be determined, the skill says that and goes no further. The file values a named gap and ranks a fabricated zero below silence, since people act on it and since the outputs reach customers, auditors and quality managers.